The clock starts at the first page, not at the most recent one, when a client reads local session messages from Anthropic's Compliance API. Tokens issued during that pass through the pages stop working 24 hours after the first page. A job paused overnight can resume if it is still inside the window; otherwise it begins again, leaving the parameter off. The expiring values are the local session messages endpoint's `page` tokens.